**Q: Doesn't the Claude API reject or dedupe old messages if I accidentally leave them in after the compaction summary? I got no error, so I think we're fine.**

The absence of an error proves nothing here. With on-demand compaction (beta `compact-2026-09-04`), summarized messages that you re-send after the `compaction` block can pass silently, and removing them is your job.

Leaving them in does two kinds of damage. The model reads the same material twice, first as the summary and then verbatim. And on a model with preserved thinking, where each replayed `thinking` block is verified against the conversation that preceded it, the thinking inside those leftover messages and in the messages after them becomes invalid. Drop every message that the compaction request carried and keep nothing from that range.